Enterprise Admin Console setup for Claude Code and the Claude for Microsoft 365 add-ins (Excel, PowerPoint, Word, and Outlook) is in beta, as announced on November 20, 2026. It is for organizations that Anthropic has set up on the console. Anthropic's changelog files the feature under the department IT and admins and under the API account type.